**I'd like one handler for both `Stop` and `SubagentStop` in my TypeScript agent. How much do their inputs overlap?**

They overlap heavily. In the TypeScript Agent SDK, `StopHookInput` has a required boolean, `stop_hook_active`, and three optional fields: `last_assistant_message`, `background_tasks` (a `BackgroundTaskSummary[]`) and `session_crons` (a `SessionCronSummary[]`). `SubagentStopHookInput` repeats all four and adds three required strings: `agent_id`, `agent_type` and `agent_transcript_path`. A shared handler can read the common fields directly and check `hook_event_name` before touching the subagent's transcript path.

```typescript
function onStop(input: StopHookInput | SubagentStopHookInput) {
  console.log(input.stop_hook_active, input.last_assistant_message);
  if (input.hook_event_name === "SubagentStop") {
    console.log(input.agent_id, input.agent_type, input.agent_transcript_path);
  }
}
```